Ibrahim's ticketing server already tells agents about new tickets, and he now wants to restructure the data it sends. Renaming fields in place would be quickest, but existing subscribers depend on the current shape.

MCP Events, the Beta extension of the Model Context Protocol, sets out how a server describes and changes its event types. The server returns each type from `events/list` with three descriptions: the `inputSchema` for subscription arguments, the `payloadSchema` for the delivered data, and the `delivery` modes it supports.

Schemas should evolve additively, so Ibrahim can extend the existing event type with something new. His restructuring is a breaking change, and a breaking change is published under a new event name. He therefore adds a second event type with the new `payloadSchema` to `events/list` instead of altering the meaning of the existing name.